**Visual token count and the downscale it triggers**

The visual token count of an image sent to the Claude API is `ceil(width / 28) * ceil(height / 28)`. An 800x600 image, for instance, costs 29 × 22 = 638. Each model caps both this count and the long edge: 4784 tokens and 2576 px for Claude 4.7 and later models, 1568 tokens and 1568 px for all others. An image beyond the limits is downscaled to the largest size that preserves its aspect ratio and meets both caps at once.